# Troubleshooting: Claude Code starts, but channel messages never arrive

A channel is an MCP server that pushes events into an open Claude Code session. The feature is in research preview, and several misconfigurations let Claude Code launch normally while nothing is delivered.

**The server is only listed in `.mcp.json`.** That entry isn't enough to push channel messages. On every plan and authentication method, you opt a channel in for the session with `--channels`:

```bash
claude --channels plugin:telegram@claude-plugins-official
```

**`claude --help` doesn't list the flag.** This is expected. During the preview, both `--channels` and `--dangerously-load-development-channels` are left out of the help output, and both work. The flag syntax and the protocol contract may change based on feedback.

**The server connects and its tools work, yet no messages come in.** Your organization probably requires the managed setting `channelsEnabled`, and it is disabled or unset. A startup warning tells you to have an admin enable it.

**The startup notice says the channel didn't register.** During the preview, `--channels` accepts only plugins on the effective allowlist. That is the Anthropic-maintained list, whose default approved set is the channel plugins in claude-plugins-official, or your organization's list if an admin has set `allowedChannelPlugins`. For any other plugin, Claude Code starts as usual without registering the channel, and the notice gives the reason.

**The plugin is on `allowedChannelPlugins` and still fails.** Check which MCP protocol revision its server negotiates. A listed channel doesn't register if its server negotiates revision 2026-07-28.